The Get Spend Limit Increase Request endpoint, part of the Claude API's beta organization endpoints, has an example 200 response with ten top-level fields: `id`, `actor`, `created_at`, `period`, `resolution`, `resolved_at`, `resolved_by`, `spend_summary`, `status` and `type`. The last of these labels the object:

```json
"type": "spend_limit_increase_request"
```

The response is a `BetaSpendLimitIncreaseRequest` object describing the request that was retrieved.